**Our agent suddenly can't save new memory files, though it still edits the old ones fine. What's going on?**

That pattern matches a full store. Every Claude Managed Agents memory store (beta) holds at most 10,000 memories. Once a store hits that number, writes that would add a memory fail. This applies both to your direct `POST /v1/memory_stores/{memory_store_id}/memories` calls and to the agent's file writes to unmapped paths.

Memories already in the store aren't affected: they stay readable and editable, which explains why updates keep succeeding. To recover, delete stale or redundant memories, or attach a fresh store for new content and keep the original attached with `read_only` access.